A property manager has a habit when Claude's reply misses a detail about a tenant's maintenance history: she adds another email, another invoice and another inspection note, then asks again. The prompt keeps growing, and the detail she wanted is now surrounded by even more text.

Each addition has a cost. Every piece of context added to a prompt pushes other pieces further into the middle of the context window, the span of text the model works from. That middle region is the attention dead zone, where large language models are more likely to miss information because they weight the edges more heavily. This is why "just give it more context" is not always the answer. Before pasting another document into her prompt for Claude, she should ask what it will displace, remove what the question doesn't need, and keep key instructions at the beginning and end.